**Will people see new messages in a Claude chat I already shared?**

I made a public link to a Claude chat yesterday and then kept talking in the same conversation this morning. I assumed the link works like a live view, so is everything I typed today visible now too?

No, the link isn't live. A public link (offered on Claude's Free, Pro, Max, and Ultra plans) shares a snapshot, meaning the chat as it stood at the moment you shared it. This morning's messages came after that moment, so they remain private. They become visible through the link only if you update the snapshot.